A record of what actually ran in a binder design session comes from two places. One is the Claude Code session transcript. The other is the set of scripts written by Claude for the GPU steps, stored with their logs and, when the work ran on Kubernetes, the applied manifests. The Binder Gauntlet guide in Anthropic's anthropics/life-sciences repository advises keeping this material alongside the run's outputs, and the scripts, logs and manifests live in the folder named `jobs/`.